**Feedback loop versus verifier subagent**

The feedback loop and the verifier subagent are two separate ideas in Claude Academy's AI-native SDLC playbook. The feedback loop is Claude checking its own work with tests, a build, or a screenshot diff, and it runs through the entire task, as many times as the work requires. The verifier subagent is one way to package the final check. It starts in a fresh context window once the session believes the work is done, so its verdict is not colored by the assumptions that produced the code.